Watching a state regulator or an EU data protection authority (DPA) means supplying an RSS URL or entering items by hand, because no automatic feed exists for them. Manual entry or a user-provided feed is likewise required for non-US regulators outside the EU DPA table. Structured feeds cover the CFPB, FTC and SEC, along with US federal agencies via the Federal Register API. These are the coverage limits of the regulatory-legal plugin, as stated in its cold-start-interview skill in Anthropic's claude-for-legal repository.